**Q: Why would Anthropic write a skill that makes Claude add questions after its own answer? It seems like it just gets in the way.**

The discernment-nudge skill in the anthropics/skills repository gives its own reason. People often take an AI answer at face value, especially when it is confidently written and well-structured. The skill says that is "usually fine." The concern is substantive answers someone will act on: spending money, making a health decision, citing a claim or committing to a plan. In those cases, the skill says, a small moment of reflection can catch a bad assumption or a missing piece of context before it matters. Its stated aim is to add that moment through a few follow-up questions, gently and without getting in the way of the answer itself.